The Foundation Building exercise in Claude Academy's AI Fluency for Students course has learners consider the perspectives of others in addition to their own values and boundaries. It poses four questions. How would you want your classmates to use AI? What would you think if your professor used AI in different ways? How would you want employees to use AI if you were an employer? What uses of AI would make you uncomfortable if others did them?